When only one part of a long PDF matters to a question, a Claude 4.6 or later model, or Claude Mythos Preview, can extract that part with its own code and leave the rest out of the context window. Fewer tokens are consumed, and the quality of the response holds. Claude Platform calls this dynamic filtering. It is part of the web fetch tool from version `web_fetch_20260209` onward, including the latest, `web_fetch_20260318`.